**Deck Check Report template: title and section order**

The Deck Check Report template belongs to the ib-check-deck skill in the Pitch Agent plugin of Anthropic's anthropics/financial-services repository. It is a Markdown outline for reporting problems found in a presentation. The title carries a placeholder for the presentation's name, and five top-level sections follow in a fixed order:

```markdown
# Deck Check Report: [Presentation Name]

## Summary
## Critical Issues
## Important Issues
## Minor Issues
## Final Checklist
```